Before deciding whether to keep a subagent as a tool, the person is shown five things: the table comparing eval variants, each task that changed with the cause read from its trace, whatever was skipped, any task that now takes a different route, and the edits made to the main agent's prompt. All five belong to the Found part of a check-in report whose other parts are Recommend and Need. That layout comes from `SKILL.md` in Anthropic's single-agent-loop-kit, and step 4 of the skill closes with it.